**`session.error` and an unmet retention requirement**

`session.error` is the event that sessions on Claude Managed Agents (beta) report when they call a model whose data retention requirement the workspace doesn't meet. The earlier agent update gives no guarantee here: it can succeed even though the required retention is missing. If this event appears after you moved an agent to a new model, the workspace's data retention is one cause to check.